**Handing a Managed Agents session its goal at creation**

An outcome with a rubric, or an ordinary user message, can travel in the same request that creates a session in the Claude Managed Agents beta, and the agent loop begins in that call. Up to 50 such events fit. A `system.message` or a tool result does not qualify, and since the check is all-or-nothing, one disallowed event fails validation for the entire list. The optional field that carries them is `initial_events`, limited to `user.define_outcome` and `user.message`.

```json
"initial_events": [
  {
    "type": "user.define_outcome",
    "description": "Build a DCF model for Costco in .xlsx",
    "rubric": { "type": "file", "file_id": "file_01..." }
  }
]
```